# Architecture decision record: "related stories" on a busy news site

**Status.** Proposed, pending a vendor comparison.

**Context.** Editors want each article to end with links to related stories in several languages. This is a recommendation task, one of the usual jobs for text embeddings alongside search and anomaly detection. Embeddings express text as numbers, which makes the semantic similarity between two articles measurable. The site serves heavy traffic, and in a large-scale production deployment inference performance carries particular weight: both embedding lookup speed and end-to-end latency count.

**Options from Voyage AI by MongoDB.**

1. `voyage-4-large` offers the best general-purpose and multilingual retrieval quality.
2. `voyage-4` is optimized for the same kind of retrieval and balances quality against efficiency.
3. `voyage-4-lite` is optimized for latency and cost.

A second stage could reorder the candidates. A reranker takes a query and a list of documents through `rerank()` and returns the list sorted by relevance to that query. `rerank-3` is the highest-accuracy option and the one recommended for most applications, while `rerank-3-lite` is the version optimized for latency and cost.

**Proposal.** Start trials with `voyage-4` for article vectors and `rerank-3` for ordering. If measured latency misses the page's target, test `voyage-4-lite` and `rerank-3-lite` in their place.

**Open condition.** The team found these models through Anthropic's embeddings guide, which is written around Voyage AI but advises assessing a variety of embeddings vendors to find the best fit for the specific use case. The record stays at "proposed" until other vendors have been run against the same articles.